# Design note: semantic search for a multilingual help center

**Goal.** A support assistant built on the Claude API must find help articles by meaning. Text embeddings fit this job: they represent text as numbers so that semantic similarity can be measured. Search is one of their uses, alongside recommendations and anomaly detection.

**Provider.** Claude's developer, Anthropic, has no embedding model to offer, so an outside vendor is needed. Voyage AI by MongoDB is the candidate covered in Anthropic's guide, which also recommends assessing a range of vendors for the specific use case.

**Evaluation criteria.** The team will compare vendors on three points. The first is how large each model's training dataset is and how relevant it is to the articles, since bigger or more domain-specific data generally gives better in-domain embeddings. The second is lookup speed and end-to-end latency, which weigh heavily in a large production deployment. The third is customization, such as continued training on private data or specialization for a narrow domain, which can help with the product's unusual vocabulary.

**Voyage AI candidates, called with `embed()`.**
- `voyage-4-large` for the best general-purpose and multilingual retrieval quality.
- `voyage-4` for a balance between quality and efficiency.
- `voyage-4-lite` if latency and cost dominate.

**Alternative for long articles split into chunks.** `voyage-context-4` is optimized for general-purpose and multilingual retrieval quality, and its chunk-level vectors carry full document context without hand-added metadata. It and its predecessor `voyage-context-3` use `contextualized_embed()` and support 1024 (default), 256, 512 and 2048 dimensions.